**Zoom scope pairs for a user's own profile and meetings**

The authorization-patterns reference in `zoom-plugin`, a partner-built Claude plugin in the anthropics/knowledge-work-plugins repository, lists two scopes for operations on a user's own resources. One is a user-level OAuth scope, and the other is an admin scope labeled S2S, for Server-to-Server OAuth. A scope is a named permission carried by an access token.

| Operation | User scope | Admin scope (S2S) |
|---|---|---|
| Get own user info | `user:read` | `user:read:admin` |
| Get own meetings | `meeting:read` | `meeting:read:admin` |
| Create meeting for self | `meeting:write` | `meeting:write:admin` |